**Q: I started commercial-legal setup from inside a project folder. It can still open contracts in my Downloads folder, can't it?**

Not if the plugin is installed with project scope. A project-scoped install of Anthropic's commercial-legal plugin can read only files in that directory, so reading documents from Downloads, Documents or Dropbox needs a user-scoped install, covered in QUICKSTART.md.

The cold-start-interview skill tells Claude to warn you about this once, before the orientation, if the working directory is inside a project rather than your home directory. You then confirm one of two options: continue with project scope and move files into that folder, or pause to reinstall user-scoped. When the working directory is your home directory, the check is skipped silently.